One part of a math lesson plan needs no lookup in the Learning Commons Knowledge Graph, even when the graph is connected and the standard, prerequisite, sub-skills, misconceptions and materials are all being fetched from it. For that part, the `k12-lesson-plan-creation` skill tells Claude to rely on training knowledge and pick 2–3 items. The items are the standards for mathematical practice, abbreviated SMPs.